**`time.sleep(60)` for a slower stand-in**

`time.sleep(60)` replaces the 2-second sleep in `run_deploy`, the stand-in for deployment code in the Python program from the Claude Managed Agents (beta) async tools tutorial:

```python
def run_deploy(tool_input: dict[str, object]) -> str:
    time.sleep(60)
    if "branch" not in tool_input:
        raise ValueError("branch is required")
    return "Deployed to staging."
```

The longer wait gives the release note draft time to arrive ahead of the deploy result. After the edit, run the program again with a new session rather than the earlier one.